Auto memory in Claude Code and project memory in Cowork are both available, and both covered under Anthropic's Business Associate Agreement (BAA), in a Claude Enterprise organization that has applied the HIPAA configuration. That configuration is the organization setting placing Claude Code (local mode) and Cowork (local mode), sessions that run on a member's own computer, under the BAA. The memory is kept on the member's computer and remains there until someone deletes it. It is not synced to the member's account.